Claude Code artifacts are live, shareable web pages that show the work a Claude Code session is doing. In announcing them on June 18, 2026, Anthropic said that they make it easier to collaborate on shared work, "so teams can spend more time building and less time communicating status updates."